**Briefing: Adopting the DrugBank Plugin for Claude**

**What the team would be connecting.** The DrugBank plugin in the Claude marketplace gives Claude access to DrugBank's Biopharma OS. By DrugBank's account, Biopharma OS is one connected knowledge graph that links scientific and commercial data, has been curated continuously for decades, and returns deterministic results that are traceable to their origin.

**Prerequisite and cost.** The plugin cannot be used without an active Biopharma OS account. An organization that is already a Biopharma OS customer can connect directly and has nothing further to purchase.

**What it can change.** Queries are read-only, but the connector is also able to write. Writing is directed at the user's own DrugBank projects and happens when the user asks for it. Two kinds of work fall under this:

- Creating and editing projects, which are pages made of data blocks and note blocks.
- Building landscapes, which map the drugs, targets, trials and sponsors in a disease area or drug class. A landscape is built either with `build_landscape` or by the landscape builder agent, which is reached through `run_agent`.

**Who controls it.** The organization's administrators can limit which actions are allowed.

**Other listed tools.** Beyond the query tools and the tools for projects and blocks, the plugin's tool list has five more entries: `create_monitor`, `monitor_block`, `list_monitors`, `pending_changes` and `adopt_fetch`. DrugBank's listing gives these by name only.